A score that appears only in a run log is not properly recorded when hill-climbing a Claude app on an eval, meaning iterating on the code to move a metric. Held-out cases that were written privately get no exemption, and neither do the raw results they produce. Anything destined for a report in a `/claude-api hillclimb` run must be stored in the recorded per-round directories, known as the `vN/` layout.